The merger-model skill in Anthropic's anthropics/financial-services repository calls synergy phase-in critical. Phase-in is the schedule on which a deal's synergies build toward their run-rate, the full ongoing level. The skill's note on it reads: "Year 1 is often only 25-50% of run-rate synergies". The phase-in timeline is also among the deal terms that the skill has Claude gather at the start of its workflow.